**Q: Switching my Python `AnthropicFoundry` client from an API key to Microsoft Entra ID. Do I just paste a token into `api_key`?**

Use the `azure_ad_token_provider` argument instead. With Anthropic's Python SDK for Claude in Microsoft Foundry, you build a token provider with `azure.identity`, using the scope `https://ai.azure.com/.default`, and hand it to the client:

```python
from anthropic import AnthropicFoundry
from azure.identity import DefaultAzureCredential, get_bearer_token_provider

token_provider = get_bearer_token_provider(
    DefaultAzureCredential(), "https://ai.azure.com/.default"
)

client = AnthropicFoundry(
    resource="example-resource",
    azure_ad_token_provider=token_provider,
)

message = client.messages.create(
    model="claude-opus-5-6",
    max_tokens=1024,
    messages=[{"role": "user", "content": "Name three uses for a hash map."}],
)
print(message.content)
```

Swap `example-resource` for the name of your Foundry resource. The `model` value here is the default deployment name of Claude Opus 5.6; if you gave your deployment a custom name, pass that name. Entra ID authentication must be enabled on the resource first.